**A phone in hand, `"cli"` in the Inference hooks request**

Someone steering a computer session from a phone may be reported to an Inference hooks verdict server as the computer's app, for example `"cli"`. Scripts, scheduled runs, connection tests, and any app, even a mobile one, may report nothing. In this Claude Enterprise-only feature, fold unfamiliar values into the unknown case and give that case a default policy when reading `source.client`:

```python
client = frame["source"].get("client")  # frame: parsed request body
if client not in {"mobile", "desktop", "web", "cli", "ide"}:
    client = None  # default policy applies
```